Error 105035 is the error that appears, together with fatal errors, when protected files of the Zoom Meeting SDK for Windows are re-signed or receive a new digital signature. `CptHost.exe` and `CptShare.dll` are two of the eight protected files. The solution given by the deployment guide in the partner-built Zoom plugin (Anthropic's knowledge-work-plugins repository) is to skip these files in the code signing process during build and deployment.